Modern Web Guidance, a plugin in the Claude marketplace, influences which techniques a coding agent chooses for web work. It steers the agent toward native browser APIs and modern standards, and away from two things: legacy patterns and unnecessary dependencies. The plugin does this by embedding up-to-date web platform expertise in the agent's context.